**`stop_reason: max_tokens` on the Claude API**

`stop_reason: max_tokens` marks a Claude API attempt that ended at the output cap set by the `max_tokens` parameter. When attempts end this way, raise `max_tokens` to 64,000. Anthropic's tests support that figure: just 7 of about 18,000 turns were longer, and cost per solved task did not rise. These internal results are directional, so confirm them on your own workload.